Near the end of the month, the owner of a greeting-card generator wonders why usage of Claude felt heavier in the first week. The app's records roll over every seven days, so there is nothing left to compare.

For Claude Platform on AWS, Anthropic recommends logging activity on a rolling basis of at least 30 days, for two purposes: understanding usage patterns and investigating issues. Thirty days is the recommended minimum, so the owner extends the seven-day window to 30 days or longer.

AWS CloudTrail, configured in the owner's AWS account, can capture requests that pass through the AWS gateway. Inference calls are Data events, which require explicit data event logging configuration and incur additional CloudTrail charges. The app's own log lines can also keep the `x-amzn-requestid` and `request-id` response headers, used with AWS support and Anthropic support respectively.